No cause is included in the `401` that a rejected Azure Workload Identity Federation exchange returns from the Claude API, so troubleshooting takes two steps elsewhere. The second step is decoding the Microsoft Entra token and holding its `iss`, `aud`, lifetime and claim names against the issuer and rule configured at Anthropic. Before that, find out why the token was denied. The Claude Console records the deny reason on its authentication history page, `https://platform.claude.com/keys/workload-identity?tab=history`.